**Why an expanded MCP App fills the chat area**

A narrow window, or a browser that lacks `Element.moveBefore`, can keep Claude's side panel from opening. If a user clicks an MCP App's expand button under such conditions, the app's rendered UI (the view) goes full screen and fills the chat area, as long as Claude offers that mode. This is the fallback for a view that asks for `fullscreen` through the MCP Apps SDK method `requestDisplayMode`.